Repository errors in the Claude Tag API (beta, Claude Enterprise organizations only) have status `400`. They come from a request that contains an added repository entry in one of a Bundle's repository lists. "Added" has a specific meaning: the entry isn't in the same list in a current read. `repository_not_available` is one code in this group.